**Hooks as approval gates in Claude Code**

A hook in Claude Code is a script that runs before Claude acts. It has three possible answers. It can allow the action, it can block the action, or it can ask, which pauses the action until the person running the session confirms it. Allow and block involve no human at the moment of the call. Ask fits only when the approver is the person at the keyboard. If approval belongs to somebody else, a release manager for instance, the hook looks up that person's recorded approval and keeps blocking until the record exists.

The release gate is the clearest illustration, but hooks run wherever Claude acts, so nothing ties them to deployment. During build, a hook can refuse edits to migrations and infrastructure when no change ticket exists. During testing, a hook can keep the agent from editing test files while it works on a fix.

Adoption starts with a written list, not with code. Engineering leadership, together with change management and compliance, records which human approvals must survive: change management sign-off, release authorization, edits to protected paths. The platform engineer turns each item into a hook, and in doing so fixes what counts as approval, whether an approved change ticket or the release manager's sign-off.

Placement decides how firm a gate is. Team hooks live in the project's `.claude/settings.json` in Git, and an engineer can switch them off, for example by setting `disableAllHooks` in local settings. Non-negotiable hooks belong in managed settings owned by the platform or IT admin, which an engineer's own settings can't disable. Even there, weaknesses in the gate script and limits in how the settings are delivered still apply.